**Is it recorded when someone shares a project with a person who hasn't joined yet?**

*A colleague shared a project with a new hire's email before that person was in our organization, then changed their mind. Would the Compliance API show any of this?*

It would show both steps. A share of a project or skill with an email address that isn't yet an organization member is a pending share, and the activity feed at `GET /v1/compliance/activities` records its creation as `pending_share_created`. If the pending share is revoked before the invitee joins the organization, the feed records `pending_share_revoked`.

```
GET /v1/compliance/activities?activity_types[]=pending_share_created&activity_types[]=pending_share_revoked
```